**When "both" is the right answer in a self-hosted Claude Managed Agents upgrade**

Special-case upgrade work for self-hosted Claude Managed Agents normally happens while the old release is still running, with settings changed only in the new release's files. Two network tasks need the old side and the new side handled together. They concern deployments that come from release 0.16.0 or earlier and whose traffic crosses a proxy, firewall, or model gateway, whether that traffic is arriving at your server or leaving it for your inference provider.

*Both path prefixes.* The new release calls paths under `/cma-server/`. A proxy or firewall that only has rules for `/cma-onprem/` can therefore make requests fail. Renaming the rules is the wrong repair, since old sandboxes and the console on your server continue to use `/cma-onprem/`. Copy each rule to the new prefix and leave the original in place.

*Both values files.* On Kubernetes, the dispatcher is the component that manages sandboxes. When it needs a different proxy or address, any dispatcher settings go into the sandbox values file of the running release and into that of the new release. You apply them with the running release's chart and resolve a `.spec.replicas` conflict if one appears. Stop the dispatcher before any of this, because changing its proxy or `ANTHROPIC_BASE_URL` while it runs can cause it to delete sessions' files.

One setting has a single correct value. The other known cause of failed requests to the new release is a Kubernetes dispatcher whose `ANTHROPIC_BASE_URL` answers with a redirect. The new dispatcher doesn't follow redirects, so the variable must hold your server's final address.